**What goes in `state_changes`**

`state_changes` is the part of a browser driver's state report (beta, Python and TypeScript SDKs) that holds everything changed since the previous report. It takes opened tabs, download events, one entry per navigation blocked by the driver's request hook, and one entry per native dialog the driver dismissed.

```python
anthropic.tools.browser.BetaNavigationRefused()
anthropic.tools.browser.BetaDialogDismissed(kind=..., message=...)
```

```typescript
{ type: "navigation_refused" }
{ type: "dialog_dismissed", kind, message }
```